**Three policies for sending a running result**

A running result, the `tool_result` with `"status": "running"` that makes a Claude API tool call async, is something your application chooses call by call. No part of the tool's definition declares it async, and only calls to custom tools are eligible. Possible policies include:

* Send one for every call of a tool known to be slow.
* Give the tool a few seconds, and send one only if it's still working.
* Add an input of your own, such as `run_in_background`, and follow Claude's choice.